Applying a Claude Tag Bundle to channels by name, which is done with a channel rule, doesn't block programmatic edits to that Bundle. The same is true of attaching it to a channel, a group direct message, a workspace, or Slack defaults (set on Claude Tag's **Slack** page in claude.ai). These are the attachments under which the Claude Tag API, a beta for Claude Enterprise organizations only, can still change the Bundle.